**Once an Access Transparency event verifies, I'm done with it forever, yes? Also, some of our events have no log index at all.**

Verified events still get compared when you see them again. With the transparency log (beta), each later read of an event must show the same index (`transparency_log_leaf_index`) and produce the same leaf bytes, the version byte plus canonical JSON, as when you verified it. An event must never lose an index it had.

As for unindexed events, timing matters. Those the Activity Feed served without an index on your first run are your pre-log history. After that, for as long as you are enrolled, no event may newly show up lacking an index.